**Q: I'm about to add reconnect logic to our C# Managed Agents client. I was going to track finished custom tool calls in a `HashSet` in memory. Good enough?**

No. The record has to be in storage that outlives the client, and it should be in place before you add reconnects. In Claude Managed Agents (beta), your function that runs a custom tool call should write twice: the call's ID before the tool starts, and the tool's output before the result is sent.

When a reconnect shows a stored call as still waiting, don't run it again. Resend the saved output, or send an error result saying that the outcome is unknown. In C#, that is a `BetaManagedAgentsUserCustomToolResultEventParams` with the call's `CustomToolUseID`, explanatory text in `Content`, and `IsError = true`.